If an app on the Flutter Zoom Video SDK uses chat, share, recording or transcription, its smoke tests for those features should be run again as part of an upgrade. An app that uses chat and recording, for example, re-runs the smoke tests for those two. This is the last step of the five-step upgrade checklist on the Version Drift page of the partner-built Zoom plugin for Claude.